**Worked example: a prompt cleanup that saved nothing**

This case comes from an eval-driven cost-reduction search on a Claude-powered app. The app's prompt began with a dated opener full of ritual that inflates the number of turns: forced plan files, a re-read after every edit, and the full test suite after every change. On audit it looked like an obvious place to cut spending.

*The prediction.* Before running, an 80% cost interval was registered for each of two cleanup cells, a cell being one tested configuration. The point prediction for the cleaned cell was a cut of about 32%.

*The result.* No saving appeared. Each of the two cells came in higher than the ceiling of its registered interval.

*What can be claimed.* The incumbent, meaning the configuration being replaced, later had its cost spread measured over identical-config runs, and both cleanup cells sat inside that spread. Saying the cleaned prompt "cost more" is therefore a statement about noise. The solid finding is that the cleanup missed its pre-registered cost interval entirely.

*Why it happened.* A census of which instructions were actually acted on showed a split. The forced-reasoning ritual was ignored completely, while a plan-file instruction was really followed in 17 of 20 runs. Removing all of it still changed nothing on the bill, since the cost of a run was bound by turn count and context growth and not by the opener's text. The explanation goes beyond ignored text being dead weight, because even the scaffolding that was obeyed was not where the cost sat.

The audit had identified what was wrong with the opener. It could not say what those faults cost, which took a measurement.